**Question:** New to legal AI here. The partners say they won't rely on Claude's summaries unless the information is accurate and explainable. Any hands-on material on that?

**Answer:** Look at the Citations recipe in the Claude Cookbook, at https://platform.claude.com/cookbook/misc-using-citations. It gives guidance on how to ensure the accuracy and explainability of information. The topic matters in legal summarization because attribution and citation support a summary's credibility, and they make it easier for legal professionals to review and verify what was summarized. For the contract summarization itself, the Cookbook has a separate summarization recipe at https://platform.claude.com/cookbook/capabilities-summarization-guide.